**Cleaning up after a Helm install of a Claude Enterprise MCP tunnel. I expected a Secret called `tunnel-connect`, but I can't find that name. What should be there?**

A Secret's name changes when you replace a connect token or your own certificate authority (CA), so yours may have a different name. These are the Secrets that an install can hold:

| Secret | Contents |
| --- | --- |
| `mcp-tunnel` | CA and server certificate, stored by setup |
| `tunnel-connect` | Connect token |
| `tunnel-setup` | Setup token |
| `tunnel-ca` | Your own CA |
| `tunnel-tls` | Your own server certificate |

Run `kubectl -n mcp-tunnel get secrets` to see what exists, and pick out `mcp-tunnel` plus each Secret that you created for a token, a CA or a certificate.